Consider a hard coding task in which the model must first gather the relevant context, then construct a solution, then check its own result. Tasks with these three stages are especially likely to run long, for many minutes in a single request, at higher effort settings. Such extended turns are default behavior in Claude Fable 5, and adjusting to them is among the biggest shifts that teams encounter with that model.